**Why a new card did not change a Claude billing address**

A Claude customer might switch payment methods and find that the billing address stayed the same. That is expected if the customer earlier requested a billing address different from the payment method address and Anthropic's Support team verified it using documentation of the primary business location. After that verification, changing payment methods no longer updates the billing address automatically.